**Why does Anthropic's Python sizing helper for Claude images swap width and height, and what exactly counts as "fits"?**

```python
import math


def count_image_tokens(width: int, height: int) -> int:
    return math.ceil(width / 28) * math.ceil(height / 28)


def resized_size(
    width: int,
    height: int,
    max_edge: int = 1568,
    max_tokens: int = 1568,
) -> tuple[int, int]:
    def fits(w: int, h: int) -> bool:
        return (
            math.ceil(w / 28) * 28 <= max_edge
            and math.ceil(h / 28) * 28 <= max_edge
            and count_image_tokens(w, h) <= max_tokens
        )

    if fits(width, height):
        return (width, height)
    if height > width:
        resized_h, resized_w = resized_size(height, width, max_edge, max_tokens)
        return (resized_w, resized_h)

    aspect_ratio = width / height
    lo, hi = 1, width
    while lo + 1 < hi:
        mid = (lo + hi) // 2
        if fits(mid, max(round(mid / aspect_ratio), 1)):
            lo = mid
        else:
            hi = mid
    return (lo, max(round(lo / aspect_ratio), 1))
```

The binary search runs along the long edge, starting at `lo, hi = 1, width`, so a portrait image (`height > width`) is handled by recursing with the sides swapped and swapping the result back. A size fits when each side, rounded up to a multiple of 28, is within `max_edge`, and the visual token count is within `max_tokens`. The returned `(width, height)` is the size before Claude pads the image. The defaults are standard-tier; high-resolution-tier models use 2576 and 4784.